**Finding out why a streamed Claude refusal still reached a TypeScript app**

Three values label a streamed refusal that surfaces despite the beta client-side refusal fallback middleware: `chain_exhausted`, `request_failed` and `no_credit_token`. TypeScript delivers them in the `kind` field through the `onError` option, which logs the error by default. PHP developers get a hook at a different moment, just before each retry to a fallback model, with the entry, its index and the message that was refused. That PHP-only option, unset by default, is `onFallback`.